`otel.SetTracerProvider(provider)` registers a global OpenTelemetry tracer provider, the object that creates spans, in a Go program. The Anthropic Go SDK traces its calls through it, provided the registration happens before the first call that should be traced. Once that line has run, the client needs no tracing option of its own.

```go
otel.SetTracerProvider(provider)

client := anthropic.NewClient()
```